**Healthy** is the value to look for under **Delivery** after you add a Claude API telemetry destination. First create activity in a workspace the destination covers: send a Messages API request from playground or from your application, or start a Managed Agents session. Then open the Console's OpenTelemetry settings page and allow about a minute for the status to appear. Should the column read **Failing**, hover over it to see the most recent error.